**Thinking parameters as a cache invalidator**

The thinking setting of a Claude API request affects the messages cache, the prompt cache tier that holds conversation history. Switching thinking from on to off, or from off to on, between two requests invalidates that tier on every Claude model. The effort setting, `output_config.effort`, follows the same rule when its top-level value changes. One case is free: sending the model's default effort explicitly is equivalent to omitting the field, so pinning the default causes no cache miss. On models that render the thinking configuration ahead of tools and system, such changes invalidate those caches too.